Before submitting a manuscript for critique, a writing-workshop app wants to measure how large the request will be and warn the author if it runs too long. The backend calls Claude Mythos 5.2 through Amazon Bedrock.

Token counting is the Claude Platform feature for measuring a request's size in tokens, and it is generally available on Bedrock overall. For Claude Mythos 5.2 and Claude Fable 5.2 on Bedrock, though, its status is unconfirmed. That term means it has not been verified either way: it is not established as working, and it is not established as unsupported. The general Bedrock status does not carry over, because Bedrock serves these models only on the `bedrock-runtime` endpoint.

The developer should test token counting with the chosen model on `bedrock-runtime` before making the length warning depend on it.